To remember why each plugin was added, a developer at a language school slips an extra notes field into the request body and lists the plugins by their friendly names. The call fails with `400` and no error code.

Both habits are invalid in a request for a Claude Tag Bundle through the Claude Tag API (beta, Claude Enterprise organizations only). A plugins request can't contain an unknown field, and an added plugin entry must be a plugin ID. Repositories have a similar rule: an entry that follows none of the accepted repository entry forms is rejected.

The developer corrects whatever the error message names. Malformed input isn't the only possibility, since the same `400` also appears when the operation doesn't apply to this channel, workspace, Bundle or organization.